**Keeping users in a Claude organization while halting SCIM management**

During a move between identity providers, an administrator needs users to keep their membership in the Claude or Claude Console organization while automatic management from the old provider ends. One setting gives both results: users stay in the organization, and events from SCIM (the automatic user provisioning sync) no longer apply to them. That setting is the provisioning mode, switched to "Invite only".